Technicians at a wind-farm maintenance contractor paste long equipment manuals and past inspection reports into Claude whenever they troubleshoot a turbine. Joel, the company's only developer, is building an integration and wants that material available to Claude as something to read. No action is involved, only access to the content.

In the Model Context Protocol (MCP), the open standard behind Claude's connectors, this kind of capability is a resource. Resources are data Claude can access, such as files, documents, and records. They are one of three forms in which an MCP server exposes capabilities to Claude, alongside tools (actions Claude can perform) and prompts (predefined interactions for specific tasks). Joel exposes the manuals and inspection reports as resources on his MCP server. Creating a new work order would be an action, so that would be a tool.